An on-call helper for a DevOps team connects Claude to GitHub, Slack, Sentry, Grafana and Splunk servers. A setup like this can use about 55k tokens in tool definitions before any work begins. The developer wants those definitions loaded on demand, but the tools come from MCP servers through the Claude API's MCP connector, so there are no hand-written definitions to flag.

The tool search tool handles this: Claude searches the catalog and loads only the deferred tools it needs. For MCP connector tools, `defer_loading` doesn't go on individual tool definitions. It goes on the `mcp_toolset` entry, the entry that represents a server's tools, in one of two places:

- `default_config`, set once to cover the whole server.
- `configs`, set per tool.

The tool search tool itself, such as `tool_search_tool_regex_20251119`, must never be deferred.